**When public interest outweighs a request to Anthropic**

Sometimes there is a public interest in information remaining available, and that is an example of a lawful reason on which Anthropic may rely to turn down a request about personal data. The underlying principle is that privacy rights have limits and are not absolute. Having a lawful reason is the condition under which Anthropic may decline a privacy rights request concerning the training data behind Claude.